Install removal for a Claude Enterprise MCP tunnel, where an install is the tunnel stack on one cluster or host, is a sequence of seven steps done in this order:

1. Find out which installs share the certificate authority (CA).
2. Move the CA if added hosts stay.
3. Test a remaining install.
4. Stop the departing install.
5. Revoke its tokens.
6. Revoke its CA if nothing else uses it.
7. Delete its credentials.

The tunnel and its connectors remain after the last step.